Repeating the same webhook subscribe request in the MCP Events Extension (SEP-3415, Final, created 2026-10-05) refers to the same subscription, and the client never has to invent or store an identifier for it. The server-derived `id` serves routing only, so holding it confers no capability. This idempotence follows from how a subscription is identified: by who is subscribing, where events are delivered, which event type is wanted and with which arguments. Written out, that identity is the tuple `(principal, delivery.url, name, arguments)`.